A business school student is preparing a talk on startups whose founders lived through the problem they later set out to solve. Assembled, the support operations platform whose Assist product relies on Claude, fits her theme. According to Anthropic's case study, Assembled's founders met the challenge of delivering personalized, high-quality service at massive scale firsthand while building support systems at Stripe. Co-founder John Wang recalled: "In the early days of Stripe, Patrick & John [Collison] would have people over to their apartment to do support tickets on rotation." He noted a perception that support is a cost center, "yet every great company starts with this type of customer obsession," and said that scaling great support is a uniquely difficult problem as a business succeeds and gets more complex.